Ines runs the test lab at a small robotics firm, and a colleague keeps praising a Claude Code plugin, an installable add-on, that he uses every day. She searched the **Discover** tab of `/plugin`, then typed `/plugin install` with its name and got `Plugin "<name>" not found in any marketplace`. She assumed the plugin had been withdrawn.

Another explanation is common. Many popular Claude Code plugins appear in none of Anthropic's marketplaces, which are its plugin catalogs. Their authors publish them in third-party marketplaces of their own, and both searches Ines tried cover only her current marketplaces.

She should ask which repository hosts the author's marketplace and read Claude Code's "Plugin security and trust" guidance, since Anthropic doesn't review third-party marketplaces. Then, in a session:

```
/plugin marketplace add <owner>/<repo>
/plugin install <plugin>@<marketplace-name>
```